**Where code can run in a HIPAA organization**

Dolores is the Owner of a Claude organization with HIPAA compliance enabled. Her engineering group wants Claude to run simulations on their laptops and on a compute cluster, and they ask her which connections are possible.

In a HIPAA organization, an Owner can let members run Claude Science code in two such places: a virtual machine on their Mac or Windows PC, which keeps code separate from their other software, and a server or cluster reached over SSH. Claude Science can't use remote control in these organizations.

Dolores must pass on a warning. Claude Science is not HIPAA eligible and isn't covered under the organization's Business Associate Agreement (BAA). That includes code Claude runs on members' computers and on machines they connect to over SSH. Protected health information (PHI) must be kept out of Claude Science.